# Worked Example: One Sales Deal Through the Tone-by-Context Matrix

Suppose a sales rep follows a single prospect from first contact to proposal, using guidelines built on the template in Tribe AI's Brand Voice plugin for Claude Cowork. The template holds that "Voice is constant. Tone flexes by context," and its Tone-by-Context Matrix rates eight contexts on formality, energy and technical depth. Five of those contexts arise in this deal. The other three are social media, customer success and internal comms.

1. **The first message is cold outreach.** Formality is medium, energy is high and technical depth is low. The key principle is "Hook fast, earn attention."
2. **The prospect agrees to a discovery call.** Formality stays medium, energy eases to medium-high and depth rises to medium, under the principle "Ask more than tell."
3. **The rep sends a follow-up email.** Formality and energy are both medium and depth is low-medium. The aim is to "Add new value each touch."
4. **A demo is scheduled.** Demos and presentations take medium-high formality, high energy and high technical depth: "Show, don't just describe."
5. **The deal reaches an enterprise proposal.** Formality moves to high, energy drops to medium and depth remains high, guided by "ROI and precision."

For more detail at steps 1, 2 and 5, the rep can turn to the template's Context-Specific Guidelines. They cover cold outreach, discovery calls, proposals and RFPs, and social media, all with the same structure:

```markdown
#### Cold Outreach
- **Overall tone**: [description]
- **Opening approach**: [what works]
- **Do's**: [list]
- **Don'ts**: [list]
- **Example**: "[sample opening line]"
```

Demos and follow-up emails have rows in the matrix but are not among those four headings.